**Q: My host restarted mid-turn and the TypeScript Claude Agent SDK re-ran the turn. How do I detect that?**

Check `resume_reason`. Version 0.3.268 added it to assistant, stream-event and result messages, set at that time only on the automatic re-run of a turn that a host restart interrupted. That version also changed `user_message_uuid` on such a re-run to name the turn's last user prompt.

Version 0.3.269 stamped `user_message_uuid`, `user_message_uuids` and `resume_reason` on a turn's first complete assistant message as well as its first stream event when partial messages are on.

Version 0.3.290 widened the scope: the three fields were also set on a turn that a restarted worker resumes from a permission answer or from tool calls still in flight.